# Timeline: emptying a classic project while the Compliance API budget runs out

A classic project is one whose `is_coordinated` field is `false`. This trace follows a script that deletes one through the Compliance API while other jobs share the parent organization's 600 requests per minute.

1. The script sends `DELETE /v1/compliance/apps/projects/{project_id}` and receives `invalid_request_error`. The type alone could belong to a 400, so the script reads the status, finds 409, and concludes that the request was valid and authorized but conflicts with the project's state. The message says chats are attached.

2. It collects user IDs from List organization users. This step is required because the chat list accepts `project_ids[]` only with at least one `user_ids[]` value.

3. It lists the project's chats:

   ```text
   GET /v1/compliance/apps/chats?user_ids[]={user_id}&project_ids[]={project_id}
   ```

4. A request for a later page returns 429 Too Many Requests with `retry-after: 25`. The script sleeps for 25 seconds and asks again with the same pagination cursor, the position saved after the last successful page. The refused request returned no data, so that cursor is still correct and must not be advanced.

5. With the list complete, it removes each chat:

   ```text
   DELETE /v1/compliance/apps/chats/{claude_chat_id}
   ```

6. It sends the project delete from step 1 again, now that no chats are attached.

The two failures needed opposite handling. The 429 required a timed wait followed by an identical request. The 409 required a change to the project before the delete was worth resending. Switching to another key at step 4 would not have helped, since Compliance Access Keys and the Admin API keys of linked organizations all spend the same budget.